From v5.13.5 onward, a Zoom App in Layers API camera mode can have the user's own video mirrored for self-view. The setting is passed along with the position, size and layer order when the Zoom Apps SDK method `drawParticipant` draws that video. According to the Zoom plugin in Anthropic's knowledge-work-plugins repository, the option to add is `cameraModeMirroring: true`.

```javascript
await zoomSdk.drawParticipant({
  participantUUID: myUUID,
  x: 0, y: 0,
  width: rtWidth, height: rtHeight, // virtual camera frame size
  zIndex: 1,
  cameraModeMirroring: true
});
```